Late in a debugging session, a freelance integrator tries to read a client's Zoom boards with a server-level token and is told that the token is invalid. The message reads:

```text
Invalid access token, does not contain scopes:[whiteboard:read:admin,whiteboard:read]
```

The Zoom plugin for Claude, a partner-built plugin in the anthropics/knowledge-work-plugins repository, lists this text in its Whiteboard MCP reference as one possible runtime error shape. It can appear from Zoom Whiteboard MCP when a Server-to-Server (S2S) OAuth token lacks the expected scopes, the permissions attached to the token. A successful `tools/list` call does not rule it out, since S2S can complete protocol discovery while read-tool execution still needs separate validation for the app. The reference advises using user OAuth first, which was the verified working path for `list_whiteboards` and `get_a_whiteboard`.